**A leftover long-context beta in a fallback setup**

Suppose a shared Claude API client attaches a long-context beta to calls, while the models in use have a 1M-token context window. On those models the header has no effect. If the application also uses fallback credit (beta), in which a token from a refusal is redeemed on a retry to another model, the header should be removed in two places: the original call, which may end in a refusal, and the retry. Removing it from only one would make the betas differ. The beta in question is `context-1m-2025-08-07`.